**Old habit: when a model reasons poorly, I fix the prompt. Claude Opus 4.8 at `low` effort is giving thin answers on a multi-stage data reconciliation. Same fix?**

Change the setting first. Running moderately complex tasks at `low` carries some risk that Claude Opus 4.8 under-thinks. When reasoning on a complex problem looks shallow, move the effort parameter up to `high` or `xhigh` instead of trying to prompt your way around it.

The exception is when latency forces you to remain at `low`. In that case, add a targeted instruction:

```text
This task involves multistep reasoning. Think carefully through the problem before responding.
```

So the prompt fix is still available, as the option for when raising effort is off the table.